**The post-cutover check**

The post-cutover check follows a measured latency-optimization search, which weighs many changes to a Claude API workload on an eval. Once production has switched to the chosen configuration, the production timing logs are examined. They are read at the chosen latency percentile, the same percentile at which the search reported seconds for its results and for the baseline setup.